The owner of a bicycle repair shop wants customers to receive a text message when their bike is ready, and he has hired a freelancer to send those messages through Zoom. The freelancer needs the exact name of the permission that her app should request.

Zoom names such permissions OAuth scopes. In the classic OAuth scopes reference of the Zoom plugin's oauth skill, kept under `partner-built/zoom-plugin` in `anthropics/knowledge-work-plugins`, the SMS category holds `contact_center_sms:write:admin`. Its description is "send sms", and it is associated with exactly one API, Send an SMS. That call is the one her app needs for the pickup notices. Since nothing else is listed under this scope, she would have to look up any other Zoom API separately to find the scope associated with it.